**Using the same task recipes across Excel, PowerPoint, Word, and Outlook**

To have your reusable task recipes on hand in every Claude for M365 add-in, sign in directly with your Claude account and enable them in your Claude settings. These recipes are called Skills, and once enabled there they carry across Claude for Excel, PowerPoint, Word, and Outlook. The exception is a third-party platform connection, such as Microsoft Foundry or an LLM gateway, where Skills from Claude settings aren't available.